**Q: New to Contentsquare here. Does its Claude plugin include anything that recommends things, or is it purely for looking stuff up and computing numbers?**

Recommendation tools are included. The Contentsquare plugin for Claude, as shown in the Claude marketplace, lists four tools whose names begin with "recommend": `recommendMappings`, `recommendGoals`, `recommendPageGroups` and `recommendSegments`. Their names cover mappings, goals, page groups and segments. Three of those four subjects also have a matching search tool in the same plugin, namely `searchMappings`, `searchGoals` and `searchSegments`, while page groups appear in tools such as `getPageGroupsForMapping` and `computePageGroupMetrics`. The four recommendation tools count toward the 21 tools listed for Contentsquare, an experience analytics platform for digital businesses.